Grace keeps the books for a design agency. Each month she chases an engineer for spending figures on the company's Claude API account, and when payment details need changing she has to borrow someone's time for that too.

The Billing role in the Claude Console is meant for a person like her. Someone with Billing can manage billing details, view usage and cost data, use the playground, and view MCP tunnels. One limit comes with it: the Billing role cannot access the Claude Code workspace in the organization. That costs Grace nothing, since she doesn't write code. An Admin can assign her the role, after which she reads the usage and cost data and updates billing details on her own. A User role would not work, as it cannot view billing details.